A made-up example of an on-call responder handling an alert step by step appears among the test fixtures of Anthropic's On-Call Kit (anthropics/oncall-kit). The sequence starts with scoping, where failures over 6h are compared with yesterday's. Next comes a timeline check of releases and of merges to `ci/` paths in the last 2h, followed by a reading of one complete failure log, "not just the summary." A root cause and a fix are then stated, and the incident is closed when metrics return to baseline. This fictional thread, which records no real incident, is the file `test-fixtures/corpus/threads/INC-2010.md`.